# Pairing session: why tool definitions outlive their calls

Two engineers debug an agent built on the Claude Messages API with async tools. In this feature, a running result is a `tool_result` with `status: "running"`, a late result follows an earlier result of the same call, and a request that has either kind lists the wait tool in `tools`.

**Ines:** I added the wait tool and got a 400, `Tool names must be unique`.

**Tomas:** You already have a custom tool called `wait`, the one that pauses the crawler. The wait tool is always named `wait`, so yours has to change. Call it `pause_crawler`.

**Ines:** Just in `tools`?

**Tomas:** There and in `messages`. Claude's earlier calls to it need the new name as well.

**Ines:** Next one: `only when the call's tool is a custom tool that the request defines`. This request doesn't even send a result.

**Tomas:** It doesn't need to. Follow the path at the start of the message. It points to a running result, and that result can be an old one.

**Ines:** It's from `crawl_site`. That call ended, so I deleted the definition.

**Tomas:** Put it back and keep it in every later request. While that running result is in `messages`, its tool must be defined as a custom tool.

**Ines:** Could I delete the late result instead?

**Tomas:** That changes nothing, because the running result needs the definition too.

**Ines:** And if the path had led to a bash call?

**Tomas:** Then the fix differs. Tools that aren't custom, such as the bash tool or the wait tool itself, can't have async calls. You would replace that call's results with one final result and send it once the tool has finished.